**Auto-register (dynamic client registration)**

**Auto-register (dynamic client registration)** is an option in the **OAuth** menu of a remote managed MCP server in the Enterprise Admin Console. It fits a server whose identity provider, the OAuth service run by the server's vendor, supports dynamic client registration. With this setting the administrator registers nothing at the identity provider and fills in no fields. Claude Desktop registers itself as a client on each device when the user first signs in.